**I'm new to this and a bit nervous. If I use the Instagram plugin for Claude, will it fire off answers to my followers by itself?**

No. The part of the Instagram plugin that handles messages is a component called `inbox`, and it sends only the replies that you approve. Its job is to read, triage and answer Instagram DMs and comments. With the plugin's Instagram connector signed in, `inbox` lists the conversations and comments that are waiting for an answer and drafts replies to them. A draft that you don't approve is not sent. The signed-in connector is the condition for this listing, drafting and sending workflow.